**Decision guide: advisor or workers?**

Suppose that you are building on Claude Platform and have decided that one Claude model should not handle everything. You want a multimodel strategy, which combines a frontier (highly capable) model with a less expensive one. Two patterns are in common use, executor-advisor and orchestrator-worker, and the nature of the handoff separates them.

**Is the thing to hand off a hard decision?** Look at the executor-advisor pattern. One model, called the executor, does the job and turns to a second model, called the advisor, for the decisions that are difficult. Picture a coding agent that works through a task and reaches a tricky choice between two designs. That choice is what gets escalated to the advisor.

**Is the thing to hand off a large quantity of work?** Look at the orchestrator-worker pattern. Here one model, the orchestrator, parcels out bulk work to worker models, and those workers are the lower-cost ones. Picture a job that requires going through a large pile of documents. That reading is the bulk that gets delegated.

| Pattern | Who hands off | What is handed off | Who receives it |
| --- | --- | --- | --- |
| Executor-advisor | Executor | Hard decisions | Advisor |
| Orchestrator-worker | Orchestrator | Bulk work | Lower-cost workers |

The verbs help as a memory aid: an executor escalates, and an orchestrator delegates.